Kwame is a freelance web developer who keeps an inventory of the tools on each client's project. One client, a language school, wants to look at its Google search data in Claude, and Kwame needs to write down what the add-on contains and which outside address it talks to.

The "What's included" part of the Claude marketplace listing for Google Search Console by Markifact gives him three entries. The first is a connector named Markifact, which connects to `api.markifact.com`. That is the address for his inventory. The other two are components named `getting-started` and `google-search-console`. The `getting-started` component covers onboarding and guidance on the plugin's workflow, and `google-search-console` works with Google Search Console through Markifact. Kwame's record for the plugin therefore lists one connector with its address and two named components.